**Worked example: a keyboard-driven Claude Code setup**

Dana uses a screen reader, edits in vim mode and manages several sessions in agent view, the list of background sessions. Her installation is Claude Code 2.1.211 (July 15, 2026).

She starts with screen reader mode, an opt-in plain-text rendering that arrived in 2.1.208 (July 14, 2026). To try it, she launches with the flag:

```bash
claude --ax-screen-reader
```

The environment variable `CLAUDE_AX_SCREEN_READER=1` would turn on the same mode. Dana prefers the third route and adds it to her settings:

```json
{
  "axScreenReader": true
}
```

When she presses Shift+Tab to cycle permission modes, the new mode is announced aloud. That announcement was added in 2.1.210 (July 14, 2026).

Next she turns to editing. Dana is used to typing `jj` to leave insert mode. The `vimInsertModeRemaps` setting, introduced in 2.1.208, maps two-key insert-mode sequences like `jj` to Escape, so she configures it there. Back in NORMAL mode she presses `s` to substitute a character and `S` to substitute a line. Version 2.1.211 made both keys work in NORMAL mode, as they do in vim.

Finally she cleans up in agent view with Ctrl+X. One worktree had its branch renamed, and Ctrl+X deletes it, following the change in 2.1.208. Another holds commits she has not pushed, and that release guaranteed Ctrl+X never destroys those. Whenever a worktree is kept, its session row stays in the list. If she later reuses a worktree name, it resets to the current base.